**Pre-launch checklist for a self-hosted Managed Agents environment**

Run through these items before real sessions reach a Claude Managed Agents environment of type `self_hosted`. Anthropic runs the agent loop, while bash, file operations and code run in your container, so every item below is yours to complete.

1. **The container is hardened.** Run it as non-root, with a read-only root filesystem and dropped capabilities.
2. **The tool process has least privilege.** Give it only the access that the agent's work requires.
3. **Outbound traffic is restricted.** No egress restriction exists by default. The sandbox reaches whatever your VPC or firewall allows until you write rules.
4. **The web tools are configured separately.** `web_search` and `web_fetch` run on Anthropic's servers, so firewall rules do not touch them. Control them in the agent toolset with `enabled`, `allowed_domains` or `blocked_domains`. The organization's web settings on the Console's Capabilities page govern them too.
5. **Trust boundaries are mapped.** Where agents run untrusted code, each trust boundary gets its own workspace and its own environment.
6. **The environment key has an owner.** Someone is responsible for custody and rotation of `ANTHROPIC_ENVIRONMENT_KEY`.
7. **Logs have a policy.** Retention and redaction are decided and applied on your side.
8. **`read_only` memory stores are understood.** When the SDK worker downloads an attached memory store to `/mnt/memory/<store-name>/`, `read_only` stops changes from being uploaded and nothing more. The `bash` tool can still edit the local files, and later tool calls in the same session see those edits until the store next changes that memory. If the agent's local view has to stay intact, turn off `bash` or mount the path read-only.